Claude Fable 5.2, Claude Opus 5.6, Claude Sonnet 5.6, Claude Haiku 5.5, and the legacy Claude Opus 4.7 differ in base price, shown here as input / output per million tokens:

| Model | Price |
| :-- | :-- |
| Claude Fable 5.2 | $8 / $40 |
| Claude Opus 4.7 (legacy) | $5 / $25 |
| Claude Opus 5.6 | $4 / $20 |
| Claude Sonnet 5.6 | $2 / $10 |
| Claude Haiku 5.5 | From $0.10 / $0.50 |

All five have a 1M-token context window and a max output of 128K tokens on the synchronous Messages API.